**Skipping key creation in Azure CMEK setup for Claude**

Of the three Azure tasks for Claude CMEK (customer-managed encryption keys), which are creating Anthropic's service principal, creating the key, and assigning the role, only the middle one can be swapped out. If your Azure Key Vault already holds a key of a supported type, you tag that key rather than making another. The other two tasks remain mandatory. Verification won't pass until the key has the organization tag, `anthropic-org-<ORGANIZATION_UUID>=true`, where the placeholder is your lowercase Anthropic organization ID.